A focused tool set is the recommended shape for tool use with the Claude API. It means limiting how many tools a request offers to Claude, because too many tools can confuse the model. For a travel assistant that reports conditions at a destination and mails an itinerary, `get_weather` and `send_email` may cover the job, and unrelated functions from the same codebase can stay out of the request.